Three new analysts start on Monday at a logistics company, and the IT administrator has only their email addresses. He wants his onboarding script to ask each of them to join the company's Anthropic organization.

The call for this job is Create Invite, one of the Invites endpoints in Anthropic's beta organization API. It invites a user to join the organization by email, which matches the information he already holds:

```
POST /v1/organizations/invites
```

The HTTP method matters because the same path serves a second operation. A `GET` request to `/v1/organizations/invites` is List Invites, which lists the organization's invites. Only `POST` on that path performs Create Invite. If he later learns that one analyst's start has been cancelled, Delete Invite at `DELETE /v1/organizations/invites/{invite_id}` deletes a pending invite.